Marco is testing an agent that writes a two-page Markdown proposal. After each run he scrolls through the whole text in his notebook just to confirm that the expected sections are there.

With Claude Managed Agents (beta), the document can be recovered from the session's event log. The Claude Cookbook sales-proposal example finds the `agent.tool_use` event in which the coordinator agent called the `write` tool, stores its content in `proposal`, and prints only lines starting with `#`, which are the Markdown headings. In the Python SDK:

```python
BETAS = ["managed-agents-2026-04-01"]
proposal = ""
for ev in client.beta.sessions.events.list(session.id, limit=1000, betas=BETAS):
    if (
        ev.type == "agent.tool_use"
        and ev.name == "write"
        and ev.input["file_path"].endswith("proposal.md")
    ):
        proposal = ev.input["content"]
        break

for line in proposal.splitlines():
    if line.startswith("#"):
        print(line)
```

Marco sees the outline at a glance, and he prints `proposal` itself when he wants the full document.